**Q: I piped input into a Claude Code command and it stopped, saying approval "couldn't be asked for here." Did it leave things half done?**

No, the command stopped before making any changes. The full message reads:

```text
Your organization's managed settings need your approval, which couldn't be asked for here. Run `claude` in a terminal and approve them, then run this command again.
```

Your organization's server-managed settings include some that you must approve in the security approval dialog. The command couldn't read from the keyboard, so it had no way to show that dialog, which can happen when its input is piped or redirected. Run `claude` in a terminal, approve the settings if the dialog appears, and then rerun your command.